The S&P Global plugin, a partner-built set of financial-data skills in Anthropic's anthropics/financial-services GitHub repository, lists two contact routes in its README. One is email to commercial@kensho.com, and the other is opening an issue in the repository. Both routes are offered for the same three kinds of message: general questions, feedback and partnership inquiries.